**First sync with the Google Drive changes feed. Where does the starting token come from?**

Call `GET /changes/startPageToken`. According to the Google Drive API v3 reference in the google-drive plugin of anthropics/claude-tag-plugins, this endpoint returns the initial cursor for the changes feed, which is the cursor-based log of modifications visible to the user. It accepts two parameters, `driveId` and `supportsAllDrives`. The request goes to the base URL `https://www.googleapis.com/drive/v3/` with a bearer token:

```
GET https://www.googleapis.com/drive/v3/changes/startPageToken
Authorization: Bearer ${GOOGLE_ACCESS_TOKEN}
```

The cursor that comes back is what you later pass as `pageToken` to `GET /changes` to fetch what has changed since that point.